At a travel-booking company, a lead agent hands hotel research to a helper agent, both built on Claude Managed Agents (beta). The developer improved the helper with `agents.update()`, but fresh sessions of the lead agent still get reports in the helper's old style.

The lead agent's own configuration is holding the helper back. An agent listed in another agent's `subagents.predefined_agents` or `workflows.predefined_agents` stays at the version it is listed at, even after the listed agent gains a new version. Updating the helper alone leaves that listing as it was.

To move the helper forward, the developer updates the lead agent with `agents.update()` and sends the list again in that update, naming either the helper's new version or no version. That change gives the lead agent a new version too, which new sessions use when they don't pin a version.